How should the loop behind a genealogy app know that the research agent has finished? The agent goes quiet in two situations: when its turn is over, and when it is waiting for the app to search a parish-records archive or approve a request. The developer's Python script treats both as the end.

Claude Managed Agents separates them through the stop reason on the `session.status_idle` event. A type of `requires_action` means the session is waiting on the client, so streaming has to continue. A loop that handles custom tools (tools the client runs) breaks only for other stop reasons. With the Anthropic Python SDK, a guard on the `case` does it:

```python
with client.beta.sessions.events.stream(session.id) as stream:
    for event in stream:
        match event.type:
            case "agent.custom_tool_use":
                handle_tool_call(event)  # the developer's function
            case "session.status_idle" if event.stop_reason.type != "requires_action":
                break
```